**Fallback entry with a null `speed` in Python, TypeScript, C# and PHP**

A fallback entry names the Claude model that takes over a refused request. These are the forms that give it a `null` speed in four SDKs:

```python
{"model": model, "speed": None}
```

```typescript
{ model, speed: null }
```

```csharp
new BetaFallbackParam(model) { Speed = null }
```

```php
BetaFallbackParam::with(model: $model)->withSpeed(null)
```

Client-side fallback uses this value to retry at standard speed. In server-side fallback it means standard with the `server-side-fallback-2026-07-01` beta, and counts as not set with `server-side-fallback-2026-06-01`.